# Worked example: analyzing quarterly reports with Claude Platform

A team has several hundred quarterly reports as PDFs. It wants a summary of each, answers that a reader can check, and an Excel workbook of results. Four needs map onto Claude Platform features.

**1. Getting the documents in.** Each report will be queried more than once, so the team uses the Files API. A report is uploaded one time, and every later request points to it by its `file_id`.

**2. Reading and answering.** The reports mix prose with figures. PDF support covers this, since Claude can read the text, pictures, charts and tables in the PDFs it is sent. To make the answers checkable, the team uses Citations, with which Claude's answers about the documents cite the exact passages supporting each claim.

**3. Running at volume.** The summaries are not needed immediately. Batch processing handles many Messages API requests asynchronously in a single batch and costs half the standard price, so the summary requests go there.

**4. Producing the workbook.** Agent Skills are reusable packages of instructions, metadata and optional scripts, and Claude uses one automatically when it is relevant to the task. Anthropic supplies pre-built Agent Skills for PowerPoint, Excel, Word and PDF files, and the Excel one suits this deliverable. If the team also has a house style for its summaries, it can write that as a Custom Skill and upload it to its workspace.

The Files API appears again at the end. Besides accepting uploads, it lets the team download files that skills or the code execution tool create, which is how the finished workbook is retrieved.